SEP-2148, the MCP Contributor Ladder created on 2026-01-15 for the Model Context Protocol project, sets minimum timelines for advancement and gives security and trust-building as their purpose. It offers four reasons. Trust is built through behavior demonstrated over time. Security risks go up when privileges escalate rapidly. A deep understanding of the project requires sustained engagement. Patterns in someone's behavior only become visible over longer periods.